**Decision guide: which Zoom Video SDK mechanism fits the job**

These questions follow the Linux Video SDK guide in the Zoom plugin, a partner-built plugin in Anthropic's knowledge-work-plugins repository.

**Which platform is the app on?** Windows and macOS both provide a Canvas API, where the SDK renders for you (into an HWND on Windows, an NSView on macOS), alongside a Raw Data Pipe that delivers YUV420 frames. Either can be used there. Linux offers the Raw Data Pipe alone, so code that relies on Canvas rendering needs its own renderer when it moves to Linux.

**Is video coming in?** Implement `IZoomVideoSDKRawDataPipeDelegate`. Frames arrive in `onRawDataFrameReceived(YUVRawDataI420* data)`, and `onRawDataStatusChanged(RawDataStatus status)` reports `RawData_On` when video starts. Connect the delegate, named `VideoRenderer` in the guide's example, by getting the `IZoomVideoSDKRawDataPipe*` from an `IZoomVideoSDKUser` and subscribing:

```cpp
IZoomVideoSDKRawDataPipe* pipe = user->GetVideoPipe();
pipe->subscribe(ZoomVideoSDKResolution_720P, new VideoRenderer());
```

**Is video going out from the app itself?** A different interface applies. Implement `IZoomVideoSDKVideoSource` with its five callbacks: `onInitialize`, `onStartSend`, `onStopSend`, `onPropertyChange` and `onUninitialized`. Keep the `IZoomVideoSDKVideoSender*` that `onInitialize` provides, and assign the object to `session_context.externalVideoSource` before the session is joined.

**Is the data audio?** Plan for a different format altogether. The guide describes raw audio as PCM 16-bit mono, sampled at 32000 Hz with 16 bits per sample on 1 channel, and held in a `char*` buffer of signed 16-bit integers.